Kwame uses Claude Code on Bedrock and has a hook that parses test output after each command. Now and then, on long test runs, the hook receives a success with nothing in it.

Claude Code 2.1.352 accounts for this. On Bedrock, Vertex and Foundry, or with telemetry off, a command that is over a minute old moves to the background when a subagent has a message. This does not happen in `claude -p` or on self-hosted runners. For a command moved this way, `PostToolUse` hooks, which run after a tool is used, see an empty success with no output.

Kwame can avoid it by setting:

```
CLAUDE_CODE_DISABLE_BACKGROUND_TASKS=1
```

The cost is broad: that variable turns off all background tasks, not just this automatic move.